**Post-incident review: cache misses after adding an effort router**

*What changed.* A support chat service on the Claude Messages API held long conversations and relied on prompt caching, which reuses the prefix of a prompt from earlier turns. An engineer added a router that inspected each user message and picked an effort level for it. Effort is the parameter that governs how many tokens Claude spends on a response. Trivial messages were sent at `low`, which was a sound aim, since `low` can significantly reduce response time and cost on simple or speed-sensitive tasks.

*What went wrong.* The router wrote its choice into the top-level `output_config.effort` field. That field covers the whole request, so each turn did run at the level the router picked. Top-level effort also shapes the rendered prompt, however, and a value that differs from the previous request can invalidate all or part of the cached prefix. Conversations that alternated between levels kept losing their cache.

*Fix.* The top-level value now stays constant for the life of a cached conversation. When a turn needs another level, the service uses per-message effort: a `system` message placed in `messages` sets the new level, and the prompt cache survives. The service runs Claude Sonnet 5.5, which accepts per-message effort on supported platforms. It uses adaptive thinking, the model's default, because with `thinking: {"type": "between_tools"}` a per-message `output_config.effort` at a different level returns a 400 error.

*Follow-up.* Per-message effort exists only on models that support it. If the service moves to a model without it, the router will be disabled for long cached sessions, and each session will keep the level chosen on its first request.